**The Zoom General App and Its Place Among App Types**

The partner-built Zoom plugin for Claude, published in Anthropic's knowledge-work-plugins repository, includes an App Types reference that sorts Zoom Marketplace apps into 3 types. A Server-to-Server OAuth app handles backend automation with no user authorization. A Webhook Only app receives events and has no API access. The remaining type, the General App, is the flexible one: its surfaces, embeds, OAuth and webhooks are all configurable.

The reference calls the General App the modular app type, because a developer picks the parts that the integration needs. One of those parts is the OAuth type, and exactly one of two must be chosen. Admin OAuth uses admin scopes, written `*:admin`, and is authorized for the entire account or for specific users. User OAuth uses user scopes and is self-service, meaning that users authorize only themselves.

Surfaces are the product contexts in which the app operates, that is, the Zoom products it can interact with. The reference names eleven: Meetings, Webinars, Rooms, Phone, Team Chat, Contact Center, Whiteboard, Virtual Agent, Events, Mail and Workflows.

Embeds are SDKs that place Zoom functionality inside the developer's own app. Three are available to a General App. The Meeting SDK embeds Zoom meetings, the Contact Center SDK embeds Contact Center, and the Phone SDK embeds Phone functionality. Meetings, Contact Center and Phone therefore appear on both lists, once as products the app can interact with and once as functionality the app can embed through an SDK.